# Design note: identifiers for indexing Compliance API activities

A tool that stores activities from the Claude Compliance API (`GET /v1/compliance/activities`) needs to know which field identifies the subject of each activity type. This note covers Dreams and identity federation.

**Dreams.** A Dream is an asynchronous memory-consolidation job. The types `platform_dream_created`, `platform_dream_cancelled` and `platform_dream_archived` share `dream_id` (`drm_01HX...`), which serves as the index key. Their `workspace_id` (`wrkspc_01HX...`) is optional and nullable. With organization-scoped credentials it is the organization's default workspace.

**Authentication attempts.** A `platform_federated_authentication` activity keeps several identifiers inside its optional `event_data` object:

- `federation_rule_id` (`fdrl_...`) is the federation rule that matched the request.
- `issuer_id` (`fdis_...`) is the registered identity issuer for the request.
- `requested_service_account_id` (`svac_...`) is the service account that the caller requested to authenticate as. It records the request, so the result must be read from `status`.

Each of these may be missing or null. Two more fields sit at the top level of the activity. `request_id` is the Anthropic API request identifier for correlation, such as `req_01HXZ4K7M9P2QR5T8V6W3Y1N0B`. `resources` is an array of the resources involved in the exchange, each an object with `type` and `id`, so it fits a child table with one row per entry.

**Archived issuers.** The `platform_federation_issuer_archived` activity records that an OIDC federation issuer was archived. The issuer's tagged ID is in the top-level field `federation_issuer_id`. The naming differs between types: authentication attempts use `event_data.issuer_id`, and the archive activity uses `federation_issuer_id`. An issuer index has to read both.